Claude's Microsoft 365 connector needs setup by the organization before anyone uses it with a work or school Microsoft account. Two roles can be involved. On Team and Enterprise plans, an Owner or Primary Owner adds the connector in Claude. On every plan, including Free, Pro, Max, and Ultra, a Microsoft Entra Global Administrator approves the connector for the Microsoft organization. Team and Enterprise customers therefore need both steps, one in Claude and one on the Microsoft side.